**Worked example: sending Claude Desktop on 3P telemetry to an OpenTelemetry collector**

An administrator runs Claude Desktop as a third-party (3P) deployment and wants its logs and metrics in the team's OpenTelemetry collector. Developers use Code sessions locally, in WSL and on SSH hosts. Two managed-configuration keys, both available since version 1.2581.0, set up the export over OTLP, the OpenTelemetry protocol.

**The address.** `otlpEndpoint` ("OTLP endpoint", a string) says where logs and metrics go, and a blank value disables the export. The administrator first considers a collector on each laptop at a loopback address and rejects the idea, because sessions over SSH send nothing to a loopback address. An SSH host has to be able to reach the endpoint, so the administrator picks a shared collector that those hosts can reach.

**The transport.** `otlpProtocol` ("OTLP protocol") accepts `http/protobuf` (the default), `http/json` or `grpc`. This collector has a gRPC receiver and a separate OTLP/HTTP receiver. Choosing `grpc` does not move everything to gRPC: some exports, such as the app's own events, still travel over HTTP to the same endpoint. `grpc` is therefore suitable only when the collector also accepts OTLP/HTTP at that address. The gRPC address here does not, so the administrator keeps `http/protobuf` and points `otlpEndpoint` at the OTLP/HTTP receiver, which is usually on port 4318.

**The result.** Code sessions in WSL and on SSH hosts report to the same collector. Their telemetry includes `process.owner`, the OS login name on the computer that runs the app, and it includes `enduser.id` unless `endUserAttribution` is off.